**I typed the Inference hooks `actor` object with every field required, since each request must come from a known person. Anything wrong with that?**

Yes, that typing is too strict. `actor` is the principal a request is attributed to, and your AI security server (the verdict service for a Claude Enterprise organization) might see this:

```json
{
  "type": "user",
  "id": "user_01AbCdEfGhIjKlMnOpQrStUv",
  "email_address": "alice@example.com",
  "groups": [{ "name": "Finance" }]
}
```

However, `id`, `email_address` and `groups` can each be null. A connection test, for instance, has a null `actor.id`. The object is discriminated on `type`, which is `"user"` here, and new values may appear, so don't lock it to one constant. When `id` is present, it stays stable across requests for the same account.